A technical writer, Hana, keeps a YAML block at the top of Claude Code's notes index and some HTML comment blocks as reminders to herself. She is about to delete them all to save room, since her editor shows 208 lines.

That deletion may gain her nothing. The auto memory index `MEMORY.md` has read limits of 200 lines or 25KB, but only the content that loads counts toward them. Claude Code strips YAML frontmatter and block-level HTML comments before loading the index, so they are excluded from the measurement. If 20 of Hana's lines are frontmatter and block comments, the loaded content is within the line limit.

The version matters here. Before v2.1.211, Claude Code measured the raw file, so frontmatter or comments could trigger the over-limit error even when the loaded content fit.